In a planned trial, every sample tube will carry a code, and a separate file will match codes to participants. The data manager is asked what the protocol should say about that file.

The FDA protocol template in Anthropic's clinical-trial-protocol skill, in the anthropics/healthcare repository, calls this the "key" for the code. When research data or samples will be coded, Section 10.1.3, Confidentiality and Privacy, suggests three things for the author to consider including. One is a description of how access to the key will be limited. Another is a description of the security measures, for which it mentions a password-protected database, a locked drawer, or other measures. The last is a list of the names or positions of the persons who have access to the key. Since positions are acceptable, the data manager can list roles such as her own instead of personal names.